`merchant_agent_runtime` is the package in Anthropic's `commerce-agents` repository that runs the merchant agent's turn loop on the Messages API. It lives in the directory `merchant-agent/runtime-messages-api`. The merchant agent is the one that a business's staff use to run the back office. The package's `MerchantAgent` class builds the static prompt and the tool array a single time. Each turn then has four parts: it prefetches the merchant context and memory facts, streams the model, executes tool calls concurrently through `merchant_agent.executor`, and yields events that the portal renders.